The 4D Framework is the model at the center of Claude Academy's "AI Fluency for small businesses" course. It has four competencies, each beginning with the letter D: Delegation, Description, Discernment, and Diligence. The course presents them as interconnected, grounding every productive AI collaboration in a business. By the end, learners can define the framework and explain how each of the four applies to small business work.